Step 2 of the clinical-trial-protocol Claude Code skill, in Anthropic's anthropics/healthcare repository, draws on two bodies of data to write Sections 1-6. Intervention metadata supplies the intervention type, name, indication and initial context. The clinical research summary from Step 1 supplies similar trials, FDA guidance, disease background and a recommended design. For structure and regulatory requirements, the subskill follows the selected protocol template, adapting it to the specific intervention and indication.